**Is there something like middleware for Claude's browser toolset? I'd like to run code before and after every browser action.**

Yes: subclass your driver, override `execute`, and call the parent's `execute` from inside it. This works with the beta browser toolset in both the Python and TypeScript Anthropic SDKs. Whatever precedes the parent call is your before hook, and it may alter the input. Whatever follows is your after hook, which gets the result and may alter it.

Here is a Python example, with `MyBrowser` as your driver and `log` and `redact` as your own helpers:

```python
class HookedBrowser(MyBrowser):
    def execute(self, context, name, input):
        log.info("before %s", name)
        result = super().execute(context, name, input)
        return redact(result) if name == "get_page_text" else result
```

This override makes the SDK count all members as implemented, so use `configs` to disable those your driver can't serve.